**Decision guide: how a post goes out through the Buffer plugin for Claude**

Buffer, a tool for planning, scheduling and analyzing social media posts, is listed in the Claude Marketplace. After a single connection, Claude can act on all of the channels in the user's Buffer account, including publishing to them. The choice of how to phrase a posting request determines when the content becomes public.

*To add a post to the line-up of upcoming content,* ask Claude to schedule it to the Buffer queue.

*To have it appear at a particular moment,* ask Claude to set a specific time.

*To send it out immediately,* ask Claude to publish right away.

*To review it before anything goes out,* ask Claude to save the post as a draft. Nothing saved this way publishes until the user approves it in Buffer.

The last option matters because of the default. Scheduled posts publish automatically, so a user who wants a review step has to request drafts explicitly. The approval itself takes place in Buffer.

For handling posts, the plugin gives Claude these tools:

- `create_post`
- `edit_post`
- `delete_post`
- `get_post`
- `list_posts`

A sixth tool, `get_aggregated_post_metrics`, is the one that deals with post metrics.